**Productised outbound tools**

The Productised plugin in the Claude marketplace has three tools with "outbound" in their names. One is `enable_outbound_personalisation`, written with the British spelling "personalisation". The other two both begin with "generate": `generate_outbound_url`, with "url" in the singular, and `generate_outbound_urls_from_csv`, with the plural "urls" followed by "from_csv".